**Q: After Cohere reranks, how do I get my chunk metadata back?**

Use each result's `index`. In the Python code of the Claude Cookbook guide "Enhancing RAG with contextual retrieval" (September 13, 2024), the documents sent to Cohere's `rerank-english-v3.0` are built in order from `semantic_results`, the candidates returned by the contextual vector database search. The code loops over `rerank_response.results`, looks up `semantic_results[r.index]` to recover the original search result and its metadata, and keeps `r.relevance_score` as the score:

```python
rerank_response = co.rerank(
    model="rerank-english-v3.0", query=query, documents=documents, top_n=k
)
retrieved_docs = []
for r in rerank_response.results:
    original_result = semantic_results[r.index]
    retrieved_docs.append(
        {"chunk": original_result["metadata"], "score": r.relevance_score}
    )
```

In this snippet `co` is a `cohere.Client`. Each entry of `retrieved_docs` pairs a chunk's metadata, including its `original_content`, with the reranker's score.